# Worked example: taking over an existing MCP tunnel install

Priya inherits an MCP tunnel stack in Claude Enterprise and is asked to move its pods to newly tainted Kubernetes nodes and give long tool calls more time during restarts.

She starts in claude.ai. The tunnel's page has a **Connect tokens** section and shows neither a **Beta** badge nor a **Beta token**, so it isn't a research preview tunnel. Either Beta marker, or the absence of that section, would have sent her to the procedure for upgrading from research preview first.

Next she locates the settings for `mcp-proxy`, the component that connects to MCP servers. The install uses Helm, so they are under `gateway.config` in `values.yaml`. The proxy's CA bundle is mounted through `gateway.extraVolumes` and `gateway.extraVolumeMounts`. Her Docker Compose test setup holds the equivalent fields in `config/mcp-proxy.yaml` and supplies the bundle as a read-only bind mount on the `mcp-proxy` service.

Running `helm show values` with the chart address gives her the chart's full set of values. For the tainted nodes she sets `tolerations`, and she adds `nodeSelector` so that the pods stay on those nodes.

For restarts she turns to `gateway.drainSeconds`, the time that a stopping tunnel client allows for open calls to end. It is unset, so the 60-second default applies. A colleague suggests 600, but the ceiling is 300, so she picks that:

```yaml
gateway:
  drainSeconds: 300
```

She puts the `drainSeconds` line inside the existing `gateway` block. Pasting a second `gateway` key would make Helm silently keep only the last block. She then applies the change.